# Worked example: estimating review usage for the security-guidance plugin

A developer has the security-guidance plugin installed in Claude Code and wants to know what a morning's work adds to usage. The plugin is offered on all plans and checks Claude's changes at three points: each edit, the end of each turn (one round of Claude responding), and each commit or push that Claude makes through its Bash tool.

**The session.** It runs in a git repository and has 12 turns. Eight of them change files, Claude makes 40 edits, and Claude commits three times.

**Per-edit pattern check.** This check is a string match that calls no model, so the 40 edits cost nothing.

**End-of-turn review.** The rule of thumb is about one review call for each turn that changes files, which gives roughly eight calls. This layer covers up to 30 changed files per turn and fires at most three times in a row.

**Commit review.** Three commits mean about three deeper reviews. Each is agentic and may use several model turns. Commit and push reviews are limited to 20 per rolling hour.

Both model-backed reviews count toward usage just as any other Claude request does.

**Changing the estimate.** A Claude Opus model handles both reviews unless you choose otherwise. `SECURITY_REVIEW_MODEL` selects the end-of-turn model, and `SG_AGENTIC_MODEL` selects the commit review model.

A layer can also be removed on its own while the others continue:

```text
ENABLE_STOP_REVIEW=0      # no end-of-turn diff review
ENABLE_COMMIT_REVIEW=0    # no commit and push review
ENABLE_PATTERN_RULES=0    # no per-edit pattern check
```

In this session, the first variable removes about eight calls and the second removes three agentic reviews. The third saves no usage, since that check was free.